**How to run a Claude Managed Agents agent's tools on your own machines**

Suppose your agent needs to run builds on hardware that your team operates. Claude Managed Agents supports this through self-hosted sandboxes.

**Step 1: Confirm how much you want to host.** With self-hosted sandboxes, your infrastructure runs the agent's tool calls while Claude stays on Anthropic's side. That covers the build scenario. The larger option, Self-hosted Claude Managed Agents, makes you the host of the entire service: the API, the agent loop and the storage in addition to the sandboxes.

**Step 2: Pick a worker.** A worker claims sessions from a self-hosted environment and runs their tool calls. Prebuilt self-hosted workers ship in these places:

- the `ant` CLI
- the Python SDK
- the TypeScript SDK
- the Go SDK

**Step 3: Review the built-in tools.** The agent toolset is the group of tools that the agent uses in its sandbox. It consists of bash, read, write, edit, glob, grep, web fetch and web search. A build agent can locate files with glob and grep, change them with edit, and start the build with bash.

**Step 4: Decide what should carry over between sessions.** If the agent should remember, say, which build targets are slow, give it a memory store. This is a collection of text documents that the agent reads and writes so that information persists across sessions. In a self-hosted sandbox, your worker handles the transfer in both directions: it downloads the memory store into the sandbox and syncs it back to the store.